Say a team gives Claude several market reports and wants a summary reflecting those reports alone, with nothing added from what Claude knows in general. The way to get this is to say so outright in the prompt, directing Claude to rely solely on the provided documents and to leave its general knowledge out. Doing so helps reduce incorrect or context-inconsistent statements, though it will not stop every one. This advanced hallucination-reduction technique is named external knowledge restriction.